**Listing telemetry destinations with a gcloud access token**

A team working from a Google Cloud project can retrieve its organization's telemetry destinations by letting the gcloud CLI print an access token inline and sending that token in the `Authorization` header:

```bash
curl https://claude.googleapis.com/v1/projects/$ANTHROPIC_GOOGLE_CLOUD_PROJECT/locations/global/claudeOrganization/invoke/v1/organizations/telemetry_destinations \
    -H 'anthropic-version: 2026-10-21' \
    -H "Authorization: Bearer $(gcloud auth application-default print-access-token)"
```

Set `ANTHROPIC_GOOGLE_CLOUD_PROJECT` before running it, because the project is part of the URL. The command is how List Telemetry Destinations is called for Claude on Google Cloud (Anthropic managed).